# True or false: assumptions carried over from other OAuth providers

Each claim below is checked against Claude Platform OAuth, a Beta Service whose behavior can change.

**"Every redirect error is in RFC 6749."** Nearly. `access_denied` (the person declined or can't approve) and `server_error` (`auth.claude.com` couldn't process the request; ask the person to try again) are standard. `user_profile_already_linked` is the only exception.

**"`state` is optional."** False. A missing `state` draws `invalid_request`, as does a missing PKCE challenge or a `user_profile_id` that isn't an active user profile in your organization.

**"Repeating `scope` on a refresh is harmless."** False for a billing connection. The token endpoint answers `invalid_scope`, the same error used for a scope that the app isn't allowed.

**"Failures always parse as JSON."** False. At the pushed authorization request (PAR) and token endpoints, rate limits, outages, an unknown `grant_type` and overlong parameters produce another format. With no string `error`, go by status and take the first match: refresh-failure handling for any refresh, no retry for `501`, backoff for `429` or `5xx`, and a fault in your request for the rest.

**"If the body is JSON, `error` is a string."** False at the revocation endpoint. A status-only refusal there may not be JSON at all, and in a JSON one `error` is an object.

**"Any `5xx` is worth retrying."** False. `501` means Anthropic has turned the endpoint off; at the revocation endpoint, contact support. That endpoint's `500` and `503` do call for backoff, and a `500` that keeps happening goes to support.

**"No `4xx` is worth retrying."** False. A revocation `429`, from too many failed requests at your IP address, is retried with backoff. A status-only `400` there means a parameter is over its limit and must be corrected.